**Questions and answers: when a Claude Enterprise offboarding or sign-out does not go smoothly**

These answers concern the Admin API member endpoints for Claude Enterprise organizations, including the beta request `POST /v1/organizations/users/{user_id}/sign_out`, which signs a member out everywhere.

*The sign-out request came back with 503. Is the job finished?* No. Keep resending it until the response is 200.

*What about a 400?* The request can return 400 with the code `cannot_sign_out_primary_owner`. The instruction to resend until 200 applies to 503.

*After a 200 for a lost device, is there more to check?* Yes. Search the audit log export or the Activity Feed for any sign-in later than the first request. Two conditions call for a repeat after 5 minutes: finding such a sign-in, or knowing that the person was signing in to an app like Claude Code. The repeat also ends any session the member has begun since then, so let them know first.

*Can this be done without the API?* An owner who has no key can use **Sign out everywhere** on the Members page of claude.ai organization settings, and can use it again for the repeat. It does not work on that owner's own account; their own sessions are signed out from account settings in claude.ai.

*While offboarding, the Python call `client.organization.users.list(email="departing@example.com")` returned nobody. What now?* A person who had not yet joined is not a member, so list invites and withdraw the `pending` one. When the lookup does return a member, pass its `id` to `DELETE /v1/organizations/users/{user_id}`, which releases their seat, if any, to the pool.